**Calling Claude Platform on AWS from C#**

Developers who write C# and want to reach Claude Platform on AWS can use a dedicated AWS client from the Anthropic C# SDK. That client was added on 2026-05-11, a little over a month after the package itself was prepared in version 0.2.0 on 2026-04-01. It lives in the Anthropic.Aws package, and the release that introduced it was version 0.4.0.